`system` is the top-level Messages API parameter for including a system prompt. In a Claude API Message Batch, created with the beta `POST /v1/messages/batches` endpoint, each request has a `params` object holding its Messages API creation parameters, and `system` goes at the top level of that object. It sits beside fields such as `model`, `max_tokens` and `messages`.